**Someone set up our `org:admin` federation rule months ago and I need to tweak it. Editing an existing rule through the Admin API is fine, right? Only creating is blocked?**

Both are blocked. For Workload Identity Federation (WIF) on Claude Platform, the restriction on OAuth-authenticated API callers covers modifying as well as creating. They can touch only rules whose `oauth_scope` is `workspace:developer` or `workspace:inference`. Every other scope falls outside their reach, with `org:admin` and `workspace:manage_tunnels` as two examples.

Open the Claude Console and make the edit there, which is also where a new rule with such a scope is created. Switching to an Admin API key doesn't help, because the WIF endpoints accept no Admin API keys at all.